`/autocompact` with no value displays the auto-compact window of your current Claude Code session, which is how full the context can get before the conversation is compacted.

```text
/autocompact
```

In a resumed conversation, wait until Claude has replied once before running it. Run it again after moving to a newer model, since Anthropic keeps evaluating the default `auto` window and can give future models a different one.